Subsection 8.3.9, Reporting of Pregnancy, in Anthropic's clinical-trial-protocol skill applies to pregnancies in female participants and in partners of male participants. Either kind is reported to the sponsor within 24 hours of awareness. For women of childbearing potential (WOCBP), detection relies on a serum β-hCG test at screening and urine pregnancy tests at later visits, and participants also self-report any missed menstrual period or suspected pregnancy. The pregnancy report form records the estimated date of conception, the estimated due date and the test result.